**Selling more than boxed goods: dates, holds, and fees**

Rooms, tickets, and phone plans differ from items on a shelf. Some are tied to a date or held for a limited time, and some carry fees that accompany the price. Three of the four runnable examples in Claude for commerce, the open-source commerce agent blueprint, address these cases. Each example pairs a customer storefront with a merchant portal, and all of the data is fictional.

*Inventory bound to time* appears in travel and entertainment. The travel storefront has date-bound inventory and an itinerary component, and its portal answers with an occupancy calendar and rate moves applied to a date window. In entertainment, customers get timed holds, waitlists, transfers, and a venue map, while merchants see event pacing and can make hold releases that add real capacity.

*Fees* appear in telecom and entertainment. Telecom's storefront shows fee disclosures authored by the server, and its portal protects regulated fees. Entertainment's storefront discloses fees on an all-in basis, and price moves in its portal preserve fees.

Entertainment is thus the one example that covers both themes, which makes it a useful reference for a ticketing business that faces holds and fee disclosures together.

The fourth example is retail. The code, along with setup instructions and safety documentation, is in the GitHub repository `anthropics/commerce-agents`. A team whose own systems resemble one of these verticals can use the blueprint's Claude Code plugin, which scaffolds the same design against those systems.